**Design note: a report of restricted and banned user profiles on Google Cloud (Anthropic managed)**

**Goal.** Produce a table of the organization's user profiles whose `enforcement_status` is `restricted` or `banned`, using the List User Profiles endpoint.

**Request.** On Google Cloud (Anthropic managed), the endpoint sits under a project path on `claude.googleapis.com`, and the bearer token comes from `gcloud auth application-default print-access-token`.

```bash
curl -G https://claude.googleapis.com/v1/projects/$ANTHROPIC_GOOGLE_CLOUD_PROJECT/locations/global/claudeOrganization/invoke/v1/user_profiles \
    -d 'enforcement_status[]=restricted' \
    -d 'enforcement_status[]=banned' \
    -H 'anthropic-version: 2026-10-21' \
    -H "Authorization: Bearer $(gcloud auth application-default print-access-token)"
```

**Filter.** `enforcement_status[]` takes four values: `unrestricted`, `pending`, `restricted` and `banned`. Sending it twice matches profiles with either value. The job must not use the `user-profiles-2026-09-04` beta header or an earlier one, since the filter is rejected with `invalid_request_error` under those headers.

**Columns.** The example profile returned by the endpoint nests two objects that supply columns:

| Object | Fields |
|---|---|
| `external_user_details` | `reference_id`, `account_status`, `entity_type`, `country`, `onboarded_at`, `email_hash`, `name_hash` |
| `programs` | `cyber` (with `status`, `requirements`, `tiers`) and `efs` |

In that example `email_hash`, `name_hash`, `requirements` and `efs` are all `null`, so the report has to tolerate empty cells.

**Failure handling.** A filtered call fails with `overloaded_error` if a profile's enforcement actions cannot be read at that moment. The job waits and repeats the call. It follows the `next_page` cursor until the value is `null`, because a filtered page with few or no profiles may still have pages after it.